**Losing system and messages cache hits after adding search**

Suppose a Claude API application using prompt caching gets cache hits on its system prompt and conversation history, then loses both on the turn where it lets Claude search the web. The toggle explains the miss. A request that turns the web search tool on when the previous request had it off invalidates the cached system and messages prefixes, and removing web search later invalidates the same two caches. Keeping web search in one state across a conversation avoids this particular invalidation.